A stylistic deviation that leaves the IP allocation unchanged is worth noting but not worth spending capital on. Language that is cosmetic but imprecise, or a survival period shorter than standard, deserves a push in the first round and can be accepted once it is the last item open. The stylistic case is rated 🟢 Low and the other two 🟡 Medium by `ip-clause-review`, the skill for reviewing IP clauses in Anthropic's claude-for-legal `ip-legal` plugin.